**Q: Sprint planning is tomorrow and fast mode for the Claude API is on the board. What should I verify before committing to it?**

Confirm five things:

1. Your model supports fast mode, and you know whether that model needs a beta header, since the requirement is given per model.
2. Fast mode is available on the platform you use.
3. You meet the access conditions.
4. Its rate limits fit your traffic.
5. Your requests use nothing that fast mode can't be combined with.

All five are given at `https://platform.claude.com/docs/en/build-with-claude/fast-mode.md`. For the fifth item, compare the features in your existing requests against the documented list of incompatible combinations.